# Line breaks in the Claude Code prompt

The Claude Code CLI runs in any terminal with no configuration at all. Terminal settings become relevant only when a specific symptom appears, and one such symptom is Shift+Enter sending a message when you wanted a new line. Fixing it is a matter of terminal configuration, which means getting the terminal to send Claude Code the right signals. Keybindings are a separate layer that decides which keys Claude Code itself responds to.

Enter submits the message. Two ways of adding a line break work in every terminal without setup: pressing Ctrl+J, and typing `\` followed by Enter.

Shift+Enter works in most terminals too, but its support depends on the terminal emulator:

- **Works immediately:** Ghostty, Kitty, iTerm2, WezTerm, Warp, and Windows Terminal 1.25 or later.
- **Works immediately on Claude Code v2.1.269 or later:** other terminals that support the kitty keyboard protocol, for example foot and Alacritty 0.16 or later.
- **Needs one run of the `/terminal-setup` command:** VS Code, Cursor, Devin Desktop, Zed, and Alacritty before 0.16.
- **Not available:** gnome-terminal, Windows Terminal before 1.25, and JetBrains IDEs such as PyCharm and Android Studio.

In the last group, Ctrl+J or `\` then Enter takes the place of Shift+Enter. Version numbers matter for two terminals in the list: Windows Terminal moves from unsupported to supported at 1.25, and Alacritty stops needing `/terminal-setup` at 0.16, provided Claude Code is v2.1.269 or later.

Running Claude Code inside tmux adds one more requirement. Even in a terminal where Shift+Enter works without setup, tmux needs its own configuration before Shift+Enter inserts a newline.